**gVisor and malicious code in an agent container**

gVisor makes the attack surface much smaller when a Claude Code or Agent SDK agent runs malicious code in its container. An agent might run such code because of prompt injection, meaning instructions embedded in the content it processes. The code executes inside the container and could attempt kernel exploits. Under gVisor, which intercepts system calls in userspace, the attacker would have to exploit gVisor's userspace implementation first, and the code would have only limited access to the real kernel.